The tier relegation process in SEP-1730, the Model Context Protocol (MCP) SDK tiering proposal created on 2025-10-29, lists the conditions under which an SDK can lose its tier. For Tier 1 (fully supported), the trigger is compliance tests continuously failing for four weeks. For Tier 2 (commitment to be fully supported), it is 20% of compliance tests continuously failing for four weeks. Issues left unaddressed for two months are a further trigger. The proposal is Final and records the design as accepted.